A developer at a logistics company uses Claude Code through Vertex, Google Cloud's Agent Platform, in the eu region. She wants quicker responses while iterating on a routing service, and she asks whether the faster option is offered on her provider and what happens if Vertex declines it.

Claude Code 2.1.322 added fast mode on Vertex. The release named three regions: global, us and eu. Her region is among them.

The release also defined the fallback. If Vertex refuses fast mode, Claude Code falls back to standard speed. Having fast mode on therefore does not guarantee fast responses, since Vertex can refuse it. Before relying on it, she should confirm that her installation includes the 2.1.322 change and that her Vertex region is global, us or eu.